RBAC Groups is a resource in the organization section of the beta Claude API that handles Claude Code managed settings for RBAC (role-based access control) groups. Its base path is:

```
/v1/organizations/claude_code/managed_settings/rbac_groups
```

Four operations belong to it: list, get, set and delete. List works on the base path itself, while get, set and delete each act on a single group named by a `{rbac_group_id}` segment appended to that path.